A university lecturer records her weekly seminars in the cloud and wants to reuse last spring's sessions next year. She assumes the videos will stay where they are until she needs them, and asks the department's developer to confirm.

They will not stay indefinitely. The Recording & Transcription guide in the partner-built Zoom plugin for Claude, kept in the anthropics/knowledge-work-plugins repository, states that Zoom cloud recordings auto-delete based on account settings, with a range of 30-120 days. The exact period depends on how the account is configured.

The guide's advice is to download and archive recordings before they expire. It shows two ways to do so: save each recording as soon as the `recording.completed` webhook (Zoom's notification that a recording is ready) arrives, or run a scheduled job that downloads recent recordings in a batch.